**Q: We have a Zoom Virtual Agent campaign on our website and are about to ship mobile apps. Does the Zoom plugin for Claude have any guidance on running one campaign in both places?**

Yes. The Zoom plugin, a partner-built Claude plugin in the GitHub repository anthropics/knowledge-work-plugins, includes a use case named "Virtual Agent Campaign Web and Mobile Wrapper". It is written for teams that want a single Zoom Virtual Agent campaign strategy covering both a website and native mobile wrappers, meaning Android or iOS apps that display the web campaign inside a WebView container. The file sits at `partner-built/zoom-plugin/skills/general/use-cases/virtual-agent-campaign-web-mobile-wrapper.md`. The plugin as a whole is for planning, building and debugging Zoom integrations.